**Q: Finance spotted that Claude Opus 5.5 is cheaper than our Claude Opus 5. What's the engineering cost of taking the discount?**

The price goes from $5 / $25 to $4 / $20 per million input / output tokens, with cache reads at $0.20 on Opus 5.5. You keep the 1M context, 128K output, tokenizer and feature set.

The engineering cost is four breaking changes on Claude Opus 5.5:

- Thinking can't be disabled. Effort is the only control, and it defaults to `medium`.
- Forced `tool_choice` returns a 400.
- Thinking blocks are tied to the model and the conversation.
- Computer use needs the `computer_toolset_20260801` toolset.

Search your code for disabled thinking, forced tool calls, replayed thinking blocks and computer use to size the work.